# Questions about reviewing Claude Tag's call notes

When a call recorder posts a transcript in a project channel, Claude Tag can reply in that post's thread with decisions and action items, file tracker tickets, and publish the notes as a page. These questions cover what happens next.

**Can we start on the tickets right away?**
Do a check first. Read the action items against the transcript before anybody picks up a ticket, and if an owner or a date is wrong, fix it in the thread.

**Who is allowed to make a correction?**
Anyone in the thread can. The correction is a plain reply, such as "The contract review is due Friday, not Thursday."

**Do we have to edit the ticket and the page separately?**
No. After a correcting reply, Claude updates the ticket and the published page so that both reflect the change.

**The notes are accurate, but the call was really about one choice. Is there a better format?**
Ask for a decision doc. From the same thread, Claude writes whatever kind of document you name, and a call that resolved one question is a good case for requesting a decision doc instead of meeting notes.

**What order makes sense for the reviewer?**
Open the transcript beside Claude's list of action items. Confirm each owner and each date, and reply in the thread with any fixes. Request a different document if notes do not suit the call. Work on the tickets begins after the action items have been checked.